A host can get the standalone proxy of Anthropic's Sandbox Runtime (srt), `srt-proxy`, in two built forms. One is a single-file Node bundle. The other is a single compiled executable that does not autoload `.env`, `bunfig.toml`, `tsconfig.json` or `package.json`. In the anthropics/sandbox-runtime repository, the commands that produce them are:

```sh
# single-file Node bundle
bun run build:srt-proxy-node
# single executable
bun run build:srt-proxy
```